**Q: Scripting our EFS setup with the Admin API. Can I reuse the credential we have for onboarding calls?**

No, that is the wrong credential for this job. When you set up your organization to offer Enterprise Frontier Safeguards (EFS) on Claude Platform through the Admin API, connecting the bucket (step 3) and creating the EFS workspace (step 4) follow the Admin API steps for customer-owned storage. Authenticate those requests with a credential obtained as described under "Authenticate your requests." The credential for onboarding calls is a separate one and shouldn't be used for these two steps.